A name that people can read and a set of string tags are two things a Go program can put on a new Claude Managed Agents vault, which stores credentials for MCP servers. The tags are key-value pairs, such as the key `external_user_id` with the value `usr_abc123`. They correspond to `DisplayName` and `Metadata` on `anthropic.BetaVaultNewParams`, which is handed to the beta method `client.Beta.Vaults.New`.

```go
params := anthropic.BetaVaultNewParams{
    DisplayName: "Alice",
    Metadata: map[string]string{
        "external_user_id": "usr_abc123",
    },
}
vault, err := client.Beta.Vaults.New(ctx, params)
```